**Making a recurring post arrive at the right local time**

A team that wants its summary at 9am Pacific should put the word "Pacific" in the setup message, and a team that wants a Friday digest at 3pm Eastern should write "Eastern". State the timezone every time you give `@Claude` a schedule in Slack. The reason is that the schedules behind Claude Tag routines operate in UTC.